**Q: One of my MCP servers died partway through a Claude Code session, and now it's marked as blocked. How do I bring it back?**

Use the `/mcp` command. The status that you're describing reads:

```
blocked by an unexpected stop earlier in this session (reconnect via /mcp)
```

It means that the server stopped unexpectedly at an earlier point in the current session and Claude Code has it blocked as a result. Run this in the session and reconnect the server from there:

```
/mcp
```

The message relates to stdio servers, meaning MCP (Model Context Protocol) servers that communicate over standard input and output, when they exit or fail to start.